`bad_request` and `misdirected` are two `X-Deny-Reason` codes of srt-proxy, the standalone HTTP proxy in Anthropic's Sandbox Runtime. `bad_request` goes with status 400. It covers a request that the decider, the process ruling on requests, cannot be asked about, a malformed request target, an HTTP/1.1 request without Host, and a head past 2 MiB. `misdirected` goes with 421. It applies when the Host header, the TLS server name or an absolute-form authority does not name the target, or the server name could not be read.